Terraform doesn't display everything that a Claude Tag channel removal deletes. A Slack channel's list of plugins, for instance, is configuration that Terraform doesn't show, yet it is deleted when the `anthropic_beta_claude_tag_slack_channel` resource is destroyed. Reviewing the Terraform files alone can therefore miss part of an irreversible loss. For Claude Enterprise organizations using Anthropic's Terraform provider with the beta Claude Tag API, the step to take first is checking the channel in claude.ai.